**No Kubernetes here, just bare-metal boxes. Every example I find for fetching an Idira SWA token for Claude uses a `/tmp` path. What do I use?**

The `/tmp/swa-agent/public/api.sock` path is for Kubernetes. On bare-metal hosts and virtual machines, the token provider (the function that fetches your JWT-SVID for the Anthropic SDK) reaches the Idira Secure Workload Access (SWA) Agent under `/run`:

```bash
export SPIFFE_ENDPOINT_SOCKET="unix:///run/swa-agent/api.sock"
```

The SPIFFE client library reads this variable to find the agent; in Python, `JwtSource()` from the `spiffe` package connects to it. Limit which processes on the host can reach the socket, since being able to fetch the workload's JWT-SVID is all a process needs to call the Claude API as that workload.